# Approving which connectors Claude Code may use

Grace manages developer tooling at a media company and wants the coding agent to plug into only the outside services her team has vetted. In Claude Code, those integrations are connectors, and two settings govern them. `allowedMcpServers` holds an approved list, which as a baseline developers can add to. Turning on `allowManagedMcpServersOnly` locks it so that only the admin's list counts.

There is an exception Grace has to handle separately. Connectors that the desktop app delivers skip this list entirely. Those are limited in organization connector settings, so her approved list alone will not constrain them. Anthropic's enterprise guide to securing coding agents lists both controls for deciding which connectors a session can use.